The portfolio-monitoring skill in Anthropic's anthropics/financial-services repository lists the financial key performance indicators (KPIs) to track for a portfolio company, with the instruction to adapt them to the company's sector. The list consists of revenue vs. budget (in $ and %), EBITDA and EBITDA margin vs. budget, cash balance and net debt, leverage ratio, interest coverage ratio, capex vs. budget, and free cash flow.